Nadia tests a museum's audio-guide app. Whenever Claude runs it in Claude Code Desktop, she watches the phone screen beside the chat, then switches to another window when she wants to scroll the exhibit list herself. She assumed the picture was only a live feed.

The iOS Simulator pane is interactive as well as a viewer. On a simulated iPhone or iPad, she taps by clicking on the device screen and swipes by dragging across it, both while Claude works and between tasks. One caution applies: she and Claude drive the same device, so she should hold off while the **Claude is using this device** badge is showing.

The pane is in public beta on macOS and needs Claude Desktop v1.24012.0 or later, macOS 15 or later, and Xcode with the iOS platform installed.